**Q: I figured that checking a credential is harmless, since it doesn't create anything. Can my agent's startup script validate its `mcp_oauth` vault credential before using it?**

Not when the script runs in a `limited` cloud sandbox. Validation of an `mcp_oauth` vault credential is among the Claude API calls that Claude Managed Agents (beta) already rejects there, so it fails now and does not wait for the staged rollout that begins on December 14, 2026. The status code depends on the key. One from the session's organization produces 400. One from another organization can produce either 400 or 403, so handle both if you log or classify the failure. Do the validation from somewhere outside the sandbox.